Merging of consecutive `user` messages is something the Claude Messages API does to a request's `messages`, and it widens what counts as "before" a late result. In async tools, a late result is a `tool_result` sent after the same call's running result. When one `user` message directly follows another, the API joins them, so the earlier message's text or image lands ahead of the result in the later one. That earlier content can therefore cause the 400 error `` `tool_result` blocks must come before other content ``.